**How do I stop Claude Code from registering the `claude-cli://` handler?**

Use the `disableDeepLinkRegistration` setting, which Claude Code 2.1.83 added on March 25, 2026. `claude-cli://` is the protocol used for Claude Code deep links, and the setting prevents registration of the protocol handler for it.

The same release included a Linux-specific change for people who keep the handler: registration of the `claude-cli://` protocol handler began to respect the `XDG_DATA_HOME` environment variable. So on Linux with 2.1.83 you had two controls, one setting to block registration altogether and one variable that registration honored when it went ahead.